To find the canonical OpenAPI JSON for Zoom's calendar endpoints, a developer goes to https://developers.zoom.us/api-hub/calendar/methods/endpoints.json. Requests themselves use a different address, the base URL `https://api.zoom.us/v2`. Both addresses for the Zoom Calendar API come from `references/calendar.md`, the Calendar reference file in the rest-api skill of the partner-built Zoom plugin for Claude, hosted in anthropics/knowledge-work-plugins on GitHub.